A Zoom Video SDK application can count its own participant-minutes (the sum of each participant's session duration) locally as users join and leave. The partner-built Zoom plugin in anthropics/knowledge-work-plugins describes this approach in its "Minutes Calculation for Billing" guide, with one sample written for React Native/JavaScript and another for Windows/C++. Each sample is a class called `UsageTracker`. The guide lists the approach as Method 3, Client-Side Tracking, after Method 1 (Session Quality API) and Method 2 (real-time webhook tracking).

```javascript
class UsageTracker {
  constructor() {
    this.sessionStart = null;
    this.participants = new Map();
  }
```